Procedure codes on a prior authorization request, written as CPT/HCPCS codes, are validated against the CMS Fee Schedule, a web source reached with the WebFetch tool rather than an MCP connector. Before the check, the user sees "Validating procedure codes via CMS Fee Schedule...". The step runs during Subskill 1, Intake & Assessment, of the Prior Authorization Review Skill (`prior-auth-review-skill`) in Anthropic's anthropics/healthcare repository.